`mcpPersistentAlwaysAllowEnabled`, a Claude Desktop managed configuration key, gained an effect on connector tools in v20.3155.1 (2026-12-24). If the key is `false`, Claude also asks before it uses the read-only tools of known connectors. With any other state, those tools began to run without asking in chats and tasks. A server's `toolPolicy` provides the exception: tools that it sets to `ask` still prompt.